**Q: What changes in /email-sequence when HubSpot or Marketo is hooked up?**

In Anthropic's Marketing plugin, the `email-sequence` skill has specific instructions for the case where a marketing automation tool or CRM is connected, and it names HubSpot and Marketo as examples. Claude is told to reference lead scoring data to inform segmentation and exit conditions, which are the rules that remove a recipient from the sequence on conversion. Lifecycle stage data is to be used to tailor the messaging for each segment. Claude should also note how to set enrollment triggers, the conditions that put someone into the sequence, based on CRM properties or list membership.